A product designer opens the benchmark notes for her survey-summary skill expecting a verdict and a to-do list. She finds neither and wonders whether something was skipped.

Those omissions are deliberate. When analyzing benchmark results, the skill-creator plugin's analyzer agent gives Claude four things not to do. It must not suggest improvements to the skill, because that belongs to the improvement step and not to benchmarking. It must not make subjective quality judgments such as "the output was good/bad". It must not speculate about causes without evidence. And it must not repeat information already in the `run_summary` aggregates, the summary figures calculated in benchmark.json before the analysis starts.

What she receives instead are observations about patterns and anomalies across runs. The analyzer's other mode, which follows a blind comparison of two skills, is the one that produces improvement suggestions for the losing skill.